**Q: I use Claude Code's screen reader mode, and the timing of new lines feels different since I updated. Can I get the old behavior back?**

Yes. Claude Code 2.1.287 changed screen reader mode to write new or changed lines without first pausing with the cursor at the start of the line. Earlier versions paused there before writing. To restore the pause, set this:

```
CLAUDE_AX_PREPARK_MS=50
```

If you don't set `CLAUDE_AX_PREPARK_MS`, screen reader mode in 2.1.287 writes the new or changed line with no initial pause. The value Anthropic's changelog gives for bringing the pause back is 50.